Aura is a plugin listed on the Claude marketplace, at claude.com/marketplace/plugins/aura. Its tagline there reads "Company intelligence & workforce analytics," which names the two areas it covers. The company side includes searching company databases and exploring corporate structures. The workforce side includes employee headcount trends along with hiring and attrition rates. An "Add to Claude" link appears on the listing.